**A new AWS KMS policy that still covers already encrypted data**

Replacing the policy on an AWS KMS key calls for one extra statement if the key already protects data as an Anthropic customer-managed encryption key (CMEK). Begin by collecting compartment IDs for all workspaces that have the key attached now and all that had it attached earlier, because current ones alone are not enough. Put those IDs in the condition below, which lets Anthropic's role keep decrypting:

```json
{
  "Sid": "AllowAnthropicCMEKDecryptExistingData",
  "Effect": "Allow",
  "Principal": {
    "AWS": "arn:aws:iam::915198916910:role/anthropic-cmek-client-us"
  },
  "Action": "kms:Decrypt",
  "Resource": "*",
  "Condition": {
    "StringEquals": {
      "kms:EncryptionContext:anthropic:compartment_uuid": ["<COMPARTMENT_UUID>"]
    }
  }
}
```

The statement goes by its Sid, `AllowAnthropicCMEKDecryptExistingData`.